Reaching Slack, Glean, Drive, Jira and many more services from Claude Cowork could be done through one tool at Zapier. Because Zapier already integrates those services among thousands of others, the team routed through a single pass-through connection, the Zapier MCP server. Head of Product Marketing Joe Stych told Anthropic in a customer Q&A that this server was what Zapier mainly relied on with Cowork.